Adspirer Ads Agent, a Claude marketplace plugin for managing ad campaigns in natural language, has a set of tools for LinkedIn Ads. These tools handle three things: sponsored content, lead generation forms and audience targeting. LinkedIn Ads is one of four platforms the plugin works with, next to Google Ads, Meta Ads and TikTok Ads.